**Do I have to pass trace IDs to the Anthropic C# SDK by hand?**

*New to distributed tracing. I want the Claude API's spans to appear under my "handle request" span, and I assume that means copying IDs around.*

With the Anthropic C# SDK, the step on your side is to make the SDK call while one of your own spans is active. A span is one timed operation in a trace, and spans nest. Calling the SDK from inside your span produces three levels: your span contains the SDK span, and the SDK span contains the API span.

```csharp
var source = new ActivitySource("MyService");

using (source.StartActivity("handle_request"))
{
    var message = await client.Messages.Create(parameters);
}
```

Add `"MyService"` to the tracer provider with `AddSource`, next to `com.anthropic.sdk.csharp*`. Manual injection of trace context into request headers is for calls made without the SDK, such as raw HTTP.